**Preparing a custom skill for production**

Before a custom skill for Claude goes into production, three things should be in place. Its history should be traceable, so changes to its files are tracked in Git. Any scripts it bundles should cope gracefully with edge cases. The skill should also have been tested, a step that is expected every time. The Claude Cookbook lists these among its skill design principles as Version Control, Error Handling and Testing.